An engineer at a staffing software firm is partway through the Verification Portal when it asks whether the organization handles protected health information (PHI). The firm already has a Business Associate Agreement (BAA) with Anthropic and a Legacy Zero Data Retention (ZDR) arrangement, and the engineer is tempted to answer quickly and move on.

With that pair of arrangements, the engineer should stop. A company holding both a BAA and Legacy ZDR should use Enterprise Frontier Safeguards (EFS, in beta) in a new organization when setting it up on Claude Models on Google Cloud (Anthropic managed). It shouldn't confirm that the current organization is free of PHI. That applies to both channels: the Verification Portal and the Anthropic account team. Access to EFS depends on a record that the organization processes no PHI, and that record rules out HIPAA readiness for the organization.